The SessionStart hook pattern, in which a hook injects instructions into a Claude Code session as it begins, is what Anthropic's Explanatory Output Style plugin uses to recreate a deprecated output style. The plugin's README compares the pattern to a CLAUDE.md file and calls the two "roughly equivalent." It names two differences in the hook's favor: the pattern is more flexible, and it allows for distribution through plugins.